A federation rule written for v2.0 Microsoft Entra tokens can fail in two ways once an Azure workload presents a v1.0 token to the Claude API. First, the v1.0 token's `aud` is the identifier URI supplied as `resource`, such as `api://<APP_ID>`, so an `audience` holding the registration's client ID is wrong; replace it with the decoded value. Second, a match on `azp` can never succeed, because the two client ID claims are mutually exclusive and a v1.0 token places the caller's client ID in `appid`.